**JSON shape for a locked-down network policy on a Claude Managed Agents environment? And which keys are mandatory?**

Set `type` to `limited`, the deny-by-default policy, and add whichever openings you need:

```json
{
  "networking": {
    "type": "limited",
    "allow_package_managers": true,
    "allow_mcp_servers": true,
    "allowed_hosts": ["api.example.com"]
  }
}
```

This block goes in the environment's `config` in the Managed Agents beta. The three fields `allow_package_managers`, `allow_mcp_servers` and `allowed_hosts` are all optional, and the two booleans default to `false`. In the example, the container may reach package registries such as PyPI and npm, the MCP server endpoints configured on the agent, and the exact host `api.example.com`. Leave out a field and that opening stays closed.